**Financial Ratio Analyzer: the first upload in "Building custom Skills for Claude"**

"Financial Ratio Analyzer" is the display name given to the first example custom skill in the Claude Cookbook tutorial "Building custom Skills for Claude", published October 15, 2025. A custom skill is a package of expertise that you create to teach Claude your organization's workflows. This one is a financial ratio calculator whose files live in `custom_skills/analyzing-financial-statements`. The tutorial uploads it with its own Python helper, `create_skill`, which wraps this call from the Anthropic Python SDK:

```python
from anthropic.lib import files_from_dir

skill = client.skills.create(display_name=display_name, files=files_from_dir(skill_path))
```